Imagine a coordinator limited to `news.example` that delegates to a researcher limited to `papers.example`. In Claude Managed Agents multiagent sessions (beta), the researcher is a roster agent, one the coordinator can spawn, and its web access is bound by both allow-lists. These two share nothing, so no site is reachable. The researcher keeps its `web_search` and `web_fetch` tools, and nothing is taken away from it, yet each attempt to use them is rejected. The failure reported for those calls is `url_not_allowed`.